A procurement lead drafting a scorecard for AI models wants to know which criteria decided the matter at a document-heavy financial firm. For Alter Domus, which administers private markets funds, Anthropic's case study names two: how accurately the model read the dense, varied financial documents the business handles, and whether it could run on infrastructure the company already trusted. Claude, running on Amazon Bedrock, met both. The second criterion pointed to AWS because Alter Domus already ran there. Building the platform on AWS kept every document and every query inside the environment that its security and compliance controls already covered. Governance and data protection were designed in from the start rather than added later.